**`version: "latest"` in the research-desk workshop**

`version: "latest"` is how the agents in the research-desk workshop, from Anthropic's cwc-workshops repository, reference the edgartools skill, their manual for pulling SEC data:

```ts
version: "latest"
```

With this setting, a newly published version of the skill is picked up automatically by the next analyst session. Act 4 relies on it: participants edit `skills/edgartools/SKILL.md`, publish a new version, and the following session uses the change.